**Sequencing rules: what must come first when self-hosted Claude Managed Agents handles files**

The Files API on a self-hosted Claude Managed Agents server is in preview. Several of its tasks go wrong when done in the wrong order. File copying here means moving attached files into a session's sandbox and the agent's outputs out of it.

**Sandbox images before the switch (Kubernetes).** Build all sandbox images, custom ones too, with the scripts and `ant` version from the release's archive. Only then turn copying on. An earlier image leaves new sandbox pods unable to run any session.

**The four enabling steps in turn (Kubernetes).** From the top directory of the running release's archive, set `$REGISTRY`, `$TAG` and `$PLATFORM`; build and push the `cma-filesync` image; edit the sandbox values file of every environment; and upgrade the sandbox chart in every environment.

**The switch before the session (Kubernetes).** Copying doesn't reach sessions whose sandbox already exists. Start a new session after the change.

**A fresh `cma-filesync` image with each upgrade (Kubernetes).** Build it again from the new archive every time. Sandbox pods can't start without it.

**The error check before the download.** After waiting for `session.files_synced`, the preview event that marks the end of a turn's output copying, list the session's events of type `session.error`. Send both `managed-agents-2026-04-01` and `self-hosted-files-2026-12-09`. These events name trouble with outputs that the server couldn't store.

**The download before the delete.** A session's outputs are removed along with the session. When the wait for `session.files_synced` ended at its time limit, the server may still be copying, so confirm that every file is in hand before deleting.